**Self-test with answers: vaults and repository mounts in Claude Managed Agents (PHP SDK)**

These exercises cover Claude Managed Agents (beta) in the Anthropic PHP SDK. A vault stores credentials for MCP servers, and a session resource is an entry in a session's `resources` array.

**Exercise 1.** An `mcp_oauth` vault credential for Slack is being created. Write out its full `refresh` block.

*Answer.* The block has a token endpoint, a client ID, a scope, a refresh token and the authentication settings for the token endpoint:

```php
'refresh' => [
    'token_endpoint' => 'https://slack.com/api/oauth.v2.access',
    'client_id' => '1234567890.0987654321',
    'scope' => 'channels:read chat:write',
    'refresh_token' => 'xoxe-1-...',
    'token_endpoint_auth' => [
        'type' => 'client_secret_post',
        'client_secret' => 'abc123...',
    ],
],
```

**Exercise 2.** In that block, at which level is `client_secret` written?

*Answer.* It is nested in `token_endpoint_auth`, beside `'type' => 'client_secret_post'`, and not directly under `refresh`.

**Exercise 3.** An agent must work on `org/frontend` and `org/backend` at once. Are two sessions required?

*Answer.* One is enough. List two `github_repository` entries in `resources`, giving each its own `url`, its own `authorization_token` and its own `mount_path`, such as `/workspace/frontend` for one and `/workspace/backend` for the other.

**Exercise 4.** A variable holds `vlt_01ABC...`. What kind of object does it identify, and which line archives it?

*Answer.* The `vlt_` prefix marks a vault, as returned in `$vault->id` by `$client->beta->vaults->create`. Archiving takes that ID:

```php
$client->beta->vaults->archive($vault->id);
```